A data analyst's script pages through a long list with the Anthropic SDK. In her OpenTelemetry traces she sees several spans with the same name for one listing, yet a different call that was retried shows up only once. She wonders whether spans are being duplicated or dropped.

Neither is happening. An SDK span named in the pattern `anthropic.<resources>.<method>`, such as `anthropic.models.list`, covers its whole request, retries included. A retried call therefore stays one span, and that span's duration includes the retries. Pagination works differently: the request for each later page of a list has its own span, so a listing that fetches three pages yields three spans.

The SDK span also has each attribute of the API span with the same name, on the condition that the SDK has the value. When counting calls on a dashboard, she counts page requests separately and retries not at all.